**When a response signals tool use but names no tool**

A tool loop has nothing to execute if Claude's response reports that it stopped for a tool yet contains no tool call. Since no follow-up request is made in that case, the response variable keeps its value and the `while` condition on `stop_reason == "tool_use"` would stay true. The Claude Cookbook's Python example of extended thinking with tools on Claude Sonnet 5.5 covers this by checking for an empty list of `tool_use` blocks and leaving the loop with `break`.

```python
while response.stop_reason == "tool_use":
    tool_use_blocks = [b for b in response.content if b.type == "tool_use"]
    if not tool_use_blocks:
        break
    ...  # otherwise run the tools and continue
```